Two changes ship together in a travel-booking agent built on the Claude API. One developer raises `max_tokens` to a huge number so that itineraries are never cut short, and another hand-edits the schema in the tool definition for flight search. Requests now fail with HTTP 400, although the JSON parses correctly.

Either edit could be the cause. The Claude API returns a 400 validation error, of type `invalid_request_error`, when `max_tokens` exceeds the model's limit. It returns the same status when a tool definition schema is invalid.

Because a 400 is not retryable, the request itself needs correcting. The team should read the `message` in the error body, bring `max_tokens` within the limit of the model being called, and repair the tool's schema. Reverting one change at a time will show whether one edit or both were at fault.